The volunteer coordinator of a food bank loses track of who promised what on weekly Zoom calls. A friend who maintains the group's Windows meeting app offers to add something that writes up each call.

What fits is Zoom's Smart Summary, which produces AI-generated meeting summaries that capture key points, action items and decisions. In the Zoom Meeting SDK for Windows it is reached through `IMeetingAICompanionSmartSummaryHelper`. The Zoom plugin in Anthropic's knowledge-work-plugins repository shows how an app handles its events: subclass `IMeetingAICompanionSmartSummaryHelperEvent`, override the callbacks, and register an instance with `SetEvent`.

```cpp
class SmartSummaryEventHandler : public IMeetingAICompanionSmartSummaryHelperEvent {
public:
    // override the Smart Summary callbacks here
};

SmartSummaryEventHandler summaryHandler;
summaryHelper->SetEvent(&summaryHandler);
```

In this code `summaryHelper` is the pointer to the Smart Summary helper. The feature has to be enabled in Zoom account settings, the meeting must be in progress, and starting it takes host privileges.